`completed`, `accepted_risk`, and `control_failed` are the three values of an attestation in claude.ai Security posture. An attestation is a person's recorded statement about a control, which is one recommended setting or practice. Completed (`completed`) says the control is in place. Accepted risk (`accepted_risk`) says it is not in place and the organization accepts the risk. Failed (`control_failed`) says it is not in place. Each attestation holds one of these values.